**One ID per end customer across platforms**

Suppose a company serves the same end customer through both the Claude API and Amazon Bedrock. That customer can have a single user profile, with a single ID that attributes requests in both places. The way to get there is to create all user profiles in the Claude API organization that serves end customers. A fresh organization per platform is the wrong home, and so is an organization reserved for the company's own usage. The rule also covers Microsoft Foundry and Claude Models on Google Cloud (Google managed).